To tidy up a budget line, the owner of a gym chain's class-scheduling bot wants Claude's safety records to stop landing in the company's Amazon S3 bucket, assuming everything else stays as it is. More than the bucket changes. In the Admin API, the setting involved is `inference_data_privacy.safeguards_storage`, and giving it type `internal` takes the workspace off Enterprise Frontier Safeguards (EFS), the beta Claude Platform feature under which the bucket served as customer-owned storage.

Once the change takes effect, which doesn't happen right away, the workspace's new Sealed Safety Data goes to Anthropic-managed storage instead of the bucket. One case differs: a workspace that returns to Legacy Zero Data Retention (ZDR) is the exception to that rule. Before sending `"safeguards_storage": {"type": "internal"}`, the owner should confirm that leaving EFS is acceptable for this workspace and find out whether it returns to Legacy ZDR.